**I've built plenty of Stripe integrations on the Charges API. If I use the Stripe plugin for Claude, it'll recommend that approach for a new project too, won't it?**

No. The Stripe plugin for Claude treats the Charges API as a legacy pattern and warns against it. The plugin steers developers toward Stripe-hosted checkout and the Payment Element. This fits the purpose stated in its Claude plugin marketplace listing, which is to help developers avoid deprecated APIs and follow Stripe's recommended patterns. For a new project, expect its guidance to cover modern Stripe APIs such as CheckoutSessions, PaymentIntents and the Billing APIs.